**How should my code work out which day is the latest one ready, without hardcoding a clock time? This is for Claude Enterprise engagement data.**

Let the API tell you. When you ask an engagement or adoption endpoint of the Claude Enterprise Analytics API (user activity, summaries, projects, skills, or connectors) for a date that isn't available yet, it returns a 400 error that names the most recent available day. Read that response, then either fetch the named day or try again later.

This is more reliable than a fixed schedule, because exact freshness varies by query and upstream pipelines sometimes run late. The typical lag is 1 day. Data that is still missing well past that point usually indicates a data pipeline failure on Anthropic's side, so contact support if the gap persists.